Jonas is modeling a retailer that plans new stores while its stock on the shelves keeps growing. He needs to know how much cash both will absorb.

The valuation reference in the initiating-coverage skill of Anthropic's financial-services repository splits capital expenditures (CapEx) in two. Maintenance CapEx is required to maintain current operations and is typically 2-4% of revenue. Growth CapEx is required for expansion, such as Jonas's new stores. The reference says to consider industry benchmarks and company guidance.

For the shelves, it defines net working capital (NWC):

```
NWC = (Accounts Receivable + Inventory) - Accounts Payable
```

NWC is modeled as a % of revenue or in days (DSO, DIO, DPO). An increase in NWC is a use of cash, so Jonas subtracts it, along with CapEx, when calculating unlevered free cash flow.